A network administrator is asked to prepare the address where a team's trace collector will receive data from Anthropic. His first draft uses the server's IP address, port 8443, and a token tacked on after a question mark.

None of those three choices is allowed. In the Anthropic Terraform provider, the `endpoint_url` argument of `anthropic_beta_telemetry_destination` is the base URL of the collector's OTLP/HTTP endpoint, and it has fixed rules:

- It must use `https`.
- It must name a hostname, not an IP address.
- If a port is given, it must be 443.
- It must not contain a query string, a fragment, or a username and password.
- It can be at most 2,048 characters long.

An address shaped like `https://gateway.example.com` meets them all. Authentication typically goes in a request header set through `headers_wo`.